Three Anthropic resources connect an Okta workload to the Claude API through Workload Identity Federation: a registered federation issuer, a service account and a federation rule. Their values can go to the Admin API, or a Claude Console wizard can create the resources. That wizard starts from the Workload identity page (`platform.claude.com/keys/workload-identity`) with the **Connect workload** button, and the option to choose for Okta is **Custom OIDC**.